**Tracing Claude calls on cloud platforms**

Teams that reach Claude through a cloud provider can trace their SDK requests just as direct Claude API users can. On AWS, the supported options are Amazon Bedrock, Amazon Bedrock (bedrock-runtime) and Claude Platform on AWS. Claude Models on Google Cloud is covered in both its Anthropic managed and Google managed forms, and Microsoft Foundry is supported too. The feature is OpenTelemetry tracing with the Anthropic SDK, and it is stable on each of these platforms and on the Claude API.